**On-fail extension trigger: the sole catch for a wrong exclusion**

The on-fail extension trigger is the one upward move in a Claude model × effort staircase walk. It fires when the top row's low-effort cell fails and that row's passing cells price near the above-grid extension tier, and the extension's low cell is then probed. Nothing else can catch a tier that was wrongly excluded from the grid, since that error is silent. Wrong inclusion is far cheaper: the entry probe is that tier's cheapest cell, and a fail there prunes a whole column.